**Letting Claude Tag sessions send GET requests to one host**

Sessions that can use a Claude Tag Bundle get `GET`, `HEAD` and `OPTIONS` access to `example.com` on port 443 from an allow rule that names the host and leaves `methods` and `ports` at their defaults.

```bash
curl https://api.anthropic.com/v1/organizations/claude_tag/bundles/$BUNDLE_ID/domains -H 'Content-Type: application/json' -H 'anthropic-version: 2026-10-21' -H 'anthropic-beta: experimental-claude-tag-2026-10-21' -H "Authorization: Bearer $ANTHROPIC_API_KEY" -d '{"action": {"type": "allow"}, "match": {"hosts": ["example.com"]}}'
```

Methods such as `POST` that only the environment had allowed for that host are stopped. The rule skips Claude's fetch tool and GitHub API and Git operations in an Anthropic-hosted environment. This beta Claude API call is Create Bundle Domain.